An operator instruction placed in the Claude API `messages` array cannot occupy the first position, `messages[0]`. Whatever precedes it has to be a user message or an `assistant` message ending in server-tool use, and whatever comes next has to be an `assistant` turn, unless the array ends there. These ordering rules govern the mid-conversation `role: "system"` message, available only on models that support it.

```typescript
// TypeScript: user before, assistant after
const messages = [
  { role: "user", content: "What is the capital of France?" },
  { role: "system", content: "Terse mode enabled - keep responses under 40 words." },
  { role: "assistant", content: "Paris." },
  { role: "user", content: "And of Spain?" },
];
```